Gustavo, a technical lead, is writing onboarding notes for new hires. His company runs on Google Cloud and calls Claude from TypeScript, and an old code comment warns that Vertex access is "private beta only." He wants to know whether that warning still belongs in the codebase and how far back the library goes.

The Anthropic TypeScript Vertex SDK began with version 0.1.0 on 2024-01-23, which added support for Google Vertex. Version 0.2.0 followed on 2024-02-13 and made messages generally available, a change that was flagged as breaking. Version 0.3.0, on 2024-03-19, reported that the Vertex API was no longer in private beta. The comment has therefore been out of date since March 2024, and Gustavo removes it. His notes also warn that code written for 0.1.0 crosses a breaking change at 0.2.0.